**Fork (Claude Code)**

A fork in Claude Code is a subagent that inherits the entire conversation so far instead of starting fresh. Subagents are assistants that handle a task in their own context window. Forks suit two situations: when any other subagent would need too much background to be useful, and when you want to try several approaches in parallel from the same starting point.